**Needing a second repository in the middle of a thread**

A Slack task with Claude Tag can turn out to require a repository that the thread didn't start with. Ask Claude to bring it in with a message like "add acme/data-pipeline". Be aware that the channel may not permit that repository, and Claude reports this only once you've approved the request. The approval is given through the **Confirm** button that Claude posts in reply.